**How to Sequence a Multi-Platform Zoom Meeting SDK Rollout**

The partner-built Zoom plugin for Claude (in the anthropics/knowledge-work-plugins repository on GitHub) lays out a typical five-step flow in its "Native Meeting SDK Multi-Platform Delivery" use case. The steps apply when an embedded Zoom meeting feature has to ship on several native platforms, and they run in this order.

1. **Settle signing and roles once.** Standardize server-side signing and role policy a single time for all platforms, and do this before anything else.
2. **Prove the baseline everywhere.** On each platform, validate the default UI join/start baseline, meaning that joining and starting a meeting work with the default interface.
3. **Hold custom UI until parity.** Add platform-specific custom UI features only after baseline parity. As long as any platform has not matched the others on the default baseline, custom interface work waits.
4. **Check versions before release.** Maintain a version matrix, a record of versions across the platforms, and run upgrade checks per platform before you release.
5. **Record disagreements in the material.** Track contradictions between wrapper docs, package artifacts, and API references.

Steps 2 and 3 depend on each other, since the custom work in step 3 is conditional on the parity that step 2 establishes. Steps 2 and 4 are both repeated for each platform, while step 1 is the one the flow says to do once. Contradiction tracking is the final item in the list.